**Collecting user input in a Zoom chatbot**

When a Zoom chatbot needs users to enter information, it can put a form inside a card, and the submitted values then reach the integration through a webhook, an event delivered to the app when something happens. This approach applies to the Zoom Chatbot API. It is described in the form-submissions example belonging to the team-chat skill of the Zoom plugin for Claude, a partner-built plugin kept under `partner-built/zoom-plugin` in the anthropics/knowledge-work-plugins repository on GitHub.